Aisha, new to a platform team, is about to change the AWS setup of a coding agent her team adapted, and she asks what routine to follow. The code came from Anthropic's riv2025-long-horizon-coding-agent-demo repository, built for the AWS re:Invent 2025 demo. Its infrastructure README gives five steps for modifying the CDK infrastructure. She compiles the TypeScript and previews the changes:

```bash
npm run build
cdk diff
```

Next she tests in the dev environment first. She then documents any new resources and outputs, and finally updates the cost estimates, which the README keeps as monthly cost tables. The routine is useful for her team's own copy, since the original repository is archived and states that issues and pull requests will not be reviewed.